# Reviewer's briefing: checks for an `anthropic_beta_deployment` change

This briefing is for people who review Terraform that uses the Anthropic provider's `anthropic_beta_deployment` resource (public beta), which binds an agent to its environment and to the `initial_events` sent to each new session.

**Does the author expect the deployment to track agent updates?** Look at `agent.agent.version`. Following new versions requires setting it to the agent's `version`. A configuration that leaves it out picks up the latest version at creation or when `id` changes, and is otherwise pinned.

**Is the retry count in range?** In a `user_define_outcome` event, which defines a task and its grading, `max_iterations` is the number of eval→revision cycles before giving up. Values above 20 exceed the maximum. An absent value means 3.

**How is the rubric supplied?** The `rubric` takes a file reference or text. The reference is a `file` object with the rubric file's `file_id`, and the text form is a `text` object with `content`. For text, confirm that the length is no more than 262144 characters. Markdown is allowed, as is plain text, and the grader treats the content as freeform text in both cases.

**Are attached documents shaped correctly?** A `document` block in a `user_message` event may set `source`, `title` and `context`, the last being extra context about the document for the model. Match the inner attribute to the form of `source`:

- `base64`: `data`, base64-encoded, and `media_type`, a MIME type such as "application/pdf"
- `file`: `file_id` of a previously uploaded file
- `text`: `data`, holding plain text
- `url`: `url`, the address of the document to fetch

Note that a document's text form uses `data`, while a rubric's text form uses `content`.